Diego added a plugin marketplace to Claude Code by pasting a link straight to its `marketplace.json` file. When he tries to install one of the listed plugins, Claude Code refuses and says the marketplace entry path does not stay inside the marketplace directory.

The way he added the marketplace is the cause. With a direct URL to `marketplace.json`, Claude Code downloads only that one file. An entry with a relative source, such as `./plugins/my-plugin`, names a folder of plugin files, and no such local files exist, so the path can't resolve.

Diego has two ways forward. He can add the marketplace from its git repository instead of the direct URL, or he can ask the marketplace author to use another plugin source for the entry.